After reapplying the setup for a Google Cloud Storage bucket that failed activation, allow 10 minutes before resending the Admin API activate request. This holds for customer-owned storage under the Enterprise Frontier Safeguards beta. The instructions for each repair come from the `message` values in `error.details.failed_checks`. One of them may tell you to create new External Storage (a new bucket registration), and in that case the new one is what you activate. The response carrying these messages is a 400 error whose `error.details.error_code` is `storage_verification_failed`.